**Q: How do I get Claude's replies into my traces? Short version, please.**

Switch the content mode to Full content. This OpenTelemetry setting controls whether spans include model prompts and responses, and it isn't shared: every destination that receives Claude API traces has its own mode, and so does every Anthropic SDK client. Pick Full content when you add a destination, or use the value `content` when you configure the SDK.

Check one thing first. Your observability platform stores the exported text under its own access and retention settings, so verify that they satisfy your organization's requirements. Also, if an organization has a HIPAA or FERPA data-handling restriction with Anthropic, its destinations export only metadata in either mode, while SDK spans are unaffected.